"We help a lot of families" is how a housing counselor usually describes her agency's work. Now she is preparing material for funding applications and wants to know what detail to gather about the services and the staff.

The grant-rfp-writer skill in Anthropic's Small Business plugin sets this out in two parts of its organization profile. Under programs, it records each program area with the outcome data behind it: who is served, how many, over what period, and with what results. Its standard is "Real numbers with real sources." Under people, it records key staff with their actual credentials, degrees, licenses and years of experience, and board composition where funders ask for it.

Her general sentence therefore becomes sourced figures for each program. The skill notes that outcome data, along with a credible theory of change, is the material that wins for nonprofits.